**When people say a scheduled agent was "rate limited," does that mean the job didn't start or that it got throttled midway?**

Those are two separate situations in Claude Managed Agents scheduled deployments (beta, header `managed-agents-2026-04-01`), and different parts of the system deal with them.

**At trigger time:** if session creation is rate-limited, the deployment immediately records a failed run whose `error.type` is `session_rate_limited_error`. There is no retry. The schedule tries again at the next occurrence, which for a weekly cron expression means a week later. If you want a session sooner, `client.beta.deployments.run(id)` starts one manually.

**Inside a running session:** rate limits on API calls that happen after the session has started are handled by the session itself.

A `session_rate_limited_error` run therefore tells you that the trigger never produced a session.